The Adobe Journey Optimizer plugin for Claude works with the retrieve APIs of Adobe Journey Optimizer (AJO). According to its listing in the Claude marketplace, the plugin turns those APIs into plain-language answers. The listing names two chores that users are spared as a result: parsing JSON and jumping across product screens. It also states that the AJO MCP server is in beta.